Which changes come first when the starting model is older than Claude Haiku 4.5? Begin with the full set that applies to Claude Haiku 4.5 code moving to Claude Haiku 5.5. Once that work is done, continue with the extras: swap the model ID, update the code execution and text editor tool versions if those tools are in use, handle additional stop reasons, allow for trailing newlines in tool call strings, and review prompts. This ordering describes the Messages API migration from Claude Haiku 3.5 or Claude Haiku 3 to Claude Haiku 5.5.